**Q: I'm a creative strategist. Does Extuitive's Lena analyze what's inside a video ad, or does it only store the file?**

It analyzes the content. According to its Claude marketplace listing, Lena can give you the following for any video: the spoken and on-screen hook (how the ad opens), the transcript, overlay text, CTA (call to action), offer, message angle, awareness stage, proof types and pacing. The listing adds that you can connect these attributes to performance to see which hooks, formats and angles win. One suggested prompt combines the two sides, asking about a creative attribute and a cost metric together: "Which hooks drove the lowest CPA in the last 30 days?"